**Q: As far as I remember, "invalid arguments" is one of the listed Protocol Errors for MCP tools. Is that still the design?**

That matches the 2025-06-18 Model Context Protocol (MCP) specification, but SEP-1303, a Final proposal created 2025-08-05, changes it in two ways. First, it removes the "invalid argument" category from Protocol Errors, the standard JSON-RPC errors. Second, it assigns every tool argument validation failure to Tool Execution Errors, which are reported in tool results with `isError: true`.

As part of this, the former `invalid argument` and `invalid input data` categories merge into one new category, `input validation errors`. The proposal describes the change as backwards compatible, since it leaves the protocol structure unaltered. SEP-1303 doesn't reflect later protocol changes, so the current specification and its changelog have the final say.